For site audits, one Claude marketplace plugin offers three tools, named for issues, pages and status: `get_audit_issues`, `get_audit_pages` and `get_audit_status`. For backlinks it offers two, an overview tool and a profile tool, called `get_backlinks_overview` and `get_backlinks_profile`. These five tools are part of OpenSEO, the search engine optimization (SEO) plugin that can be added to Claude from its listing on claude.com.